**In which situations does the readiness probe of a healthy-looking self-hosted Claude Managed Agents server report a problem? I'm writing a runbook.**

Two configurable cases belong in it.

The first is shutdown. After a stop signal, the server continues serving for the length of `server.shutdown_delay`, and during that time the probe answers `not_ready`. The delay is `0s` by default and can't exceed `5m`.

The second is a rejected credential. While the inference provider, the service that receives the server's model calls, refuses the server's credential, the probe answers `503`. This holds when `health.upstream_affects_readiness` is `true`, its default.

```yaml
server:
  shutdown_delay: 30s
health:
  upstream_affects_readiness: true
```

With these values, a stopping server serves for 30 more seconds while reporting `not_ready`.